Where does a follow-up question about a quote belong when sorting the work of a Claude car insurance chatbot? Anthropic's example files it with explaining electric vehicle coverage and linking to sources when appropriate, under product information. A warm welcome belongs to greeting and general guidance, redirecting unrelated questions belongs to conversation management, and asking eligibility questions belongs to quote generation. Together these are the four task groups of the car insurance example in the customer support agent guide.